**How Crunched developed, stage by stage**

Anthropic's case study of Crunched, an AI Excel analyst for finance and consulting professionals, describes these stages without calendar dates.

**Origin.** Philip Borge and Michael Sakowski logged 10,000+ hours of Excel work in McKinsey's private equity practice and found modeling slow and prone to error. They co-founded Crunched, with Borge as CEO. Its backers include First Round Capital, Y Combinator and 20VC.

**Before Claude Sonnet 4.5.** The team built a context searching and management system, which is Crunched's core differentiator. For each task it gathers precisely the right information, so the product can operate accurately on workbooks of any size.

**With Claude Sonnet 4.5.** The model extended that system in three ways. Parallel tool calling let it gather context from multiple workbook locations simultaneously. The extended context window let it process more information at once, lowering the risk of missing critical dependencies. Low latency allowed real-time iteration. Sakowski said, "Sonnet 4.5 is the best booster of our context searching system—it increased its range by a lot."

**At customer firms.** Crunched follows a forward-deployed model, meaning that the product is tailored to each firm's specific modeling and data integration needs. Sakowski's reasoning is that professionals already have DCF (discounted cash flow) templates and want help with firm-specific pain points, one at a time.

**Reported outcome.** Customers reported over 50% time savings on Excel modeling tasks with Claude Sonnet 4.5. Elsewhere, the case study credits Claude Sonnet 4.5 and Claude Opus 4.5 together with up to 50% time savings on investor and advisor workflows.